**Briefing for IT leaders: the claims behind Tessera AI**

*The problem as Tessera frames it.* In its Claude Marketplace listing, Tessera AI argues that most ERP (enterprise resource planning) and data transformations stall for one reason, which is that nobody has a full understanding of the systems under change.

*The proposed remedy.* Tessera says its AI agents address that gap by mapping code, configuration and data across a company's whole estate of systems. The same agents then plan and carry out the migration, a job that by Tessera's account usually occupies large teams for years.

*The promised outcome.* Tessera's claim to IT leaders has a speed half and a risk half. It says that modernization timelines are compressed, and that core operations face less risk.

*What supports the redesign.* The platform's agentic process mining is meant to locate the points where business processes break. The listing stresses that it "proposes the redesign, not just a report."

*What supports the risk claim.* Tessera states that its agents remediate custom code and integrations. The stated purpose is for mission-critical functions to survive the cutover, the switch from the existing system to its replacement.

*How to read these points.* Each one is Tessera's description of its own product. The sequence is consistent across them: understand the estate first, decide what to change, then execute the migration while keeping the business running.